**Where the Mantle token goes in Claude Desktop on 3P**

An administrator who has generated an Amazon Bedrock API key for Amazon Bedrock Mantle needs a place for it in the managed configuration of Claude Desktop on 3P, the third-party inference deployment of the app. The token is static, so profile or helper-script credentials should be chosen ahead of it whenever the provider supports them. When the static route is used, the token is entered in the **AWS bearer token** field. The key behind that field, a string supported from version 1.2581.0, is `inferenceBedrockBearerToken`.